How a person authenticates Claude Code in the terminal depends on how their organization provisioned access: a paid Claude plan, an Anthropic Console API key, Amazon Bedrock or Google Vertex AI. Anyone unsure which applies can ask their administrator or start with the paid-plan method, which most organizations use by default. That method involves running `claude` and approving a browser request, with single sign-on (SSO) if it is prompted. The command that triggers the request is `/login`.